An organization that maintains managed MCP lists for Claude Code also has a say over servers that people add in the desktop app. The choice of where those lists apply to such servers is made with `desktopMcpServersListScope`. Because Claude Code reads this key from managed settings alone, the decision rests with whoever deploys the organization's settings, and user, project and local files cannot carry it.